**Running sandboxes on a cluster that is neither GKE nor EKS**

A manufacturing firm keeps its Kubernetes cluster in its own data centre. The sysadmin, Olu, has seen setups for Google's and Amazon's services and assumes that his cluster is excluded from running self-hosted Claude Managed Agents sandboxes.

Other clusters work too, given three things. The first is the upstream Agent Sandbox controller, which manages one sandbox pod per session and is installed with the script `install-agent-sandbox.sh`. The second is a CNI, the network plugin, that enforces NetworkPolicy. The third is a RuntimeClass for gVisor or another sandboxed runtime.

The Helm chart `cma-sandboxes` has to be told that RuntimeClass's name, through the setting `runtimeClass.name`. Olu named his RuntimeClass `gvisor`, so his settings file contains:

```yaml
runtimeClass:
  name: gvisor
```

Had he chosen a different sandboxed runtime, the name of its RuntimeClass would go in the same place.